**Q: How far back does the On-Call Kit's example look for changes once CI failures spike, and which kinds of change count?**

The lookback is 2 hours. In `test-failures.md`, the fictional worked-example triage reference in Anthropic's On-Call Kit, the second check is called "Timeline". It first finds when the failure rate moved, then lists everything that changed in the preceding 2 hours. Four kinds of change are named: deploys of CI-infrastructure services, config or flag changes, merges to the pipeline definitions, and runner-image updates. The file records where to look in this form:

```
(sources: {{deploys}}, {{code}} — recent merges to ci/ paths)
```

`{{deploys}}` and `{{code}}` are placeholders rather than vendor names. If the resulting timeline explains the symptom, the first checks stop there.